Having agreed to champion a contributor's proposal, a newly active Model Context Protocol (MCP) Maintainer called Wen moves it forward by changing one label on the pull request. A reader soon points out that the markdown file still shows the old stage.

Wen is acting as sponsor, the Core Maintainer or Maintainer who takes a SEP (an MCP proposal) through review. SEP-1850, accepted on 2025-11-28, makes the sponsor responsible for status transitions in three ways. The sponsor ensures that the `Status` field in the SEP markdown file is accurate, applies matching PR labels to keep them in sync with the file's status, and communicates status changes through PR comments. For a move from `Draft` to `In-Review`, Wen updates the `Status` field, applies the `in-review` label, and leaves a comment on the pull request announcing the change.